**Q: I've got a line that takes about seven seconds to say. I believe Seedance 2.0 R2V lets me ask for exactly 7 seconds instead of rounding up to 10. Is that right, and what frame shapes can I use?**

That's right. According to the QuickDesign skill, Seedance 2.0 Reference-to-Video (`seedance-2.0-r2v`) takes any whole number of seconds from 4 to 15, and also accepts `auto`. There is no rounding to 5, 10 or 15, and the skill says to pick the tightest value that fits the segment's script, so a line that fits in seven seconds gets 7. For frame shape, the skill lists six aspect ratios: `9:16`, `16:9`, `1:1`, `4:3`, `3:4` and `21:9`.